**Checklist for the self-hosted Claude Managed Agents quickstart**

The Compose quickstart for self-hosted Claude Managed Agents depends on these items being in place:

- The release archive, with download access requested through your Anthropic account team.
- A Claude API key created in the Claude Console, which the server uses for model calls.
- The latest Docker Engine with the Compose plugin. The command is `docker compose`, not the older `docker-compose`.
- `openssl` and the `ant` CLI, both installed on the machine where Docker runs.